Stored paths for a custom Agent Skill are identical whichever way its files are arranged at upload, but the Claude Skills API accepts different arrangements by mode. For a Skill named `brand-guide`, a request with the `skills-2025-10-02` beta header needs everything inside a top-level `brand-guide` directory. A request without that header can skip the enclosing directory and put `SKILL.md` directly at the root of the upload.